A hotel group's guest app calls Claude in six places: booking changes, restaurant suggestions, complaint triage, review replies, translation and checkout summaries. The product manager asks whether a rewritten complaint-triage prompt is better. The developer responds by sketching one large test harness meant to cover all six features with a single overall score.

Evals for a Claude application should be scoped as one eval per flow. An eval is a set of input examples, a way to run the app on each, and a way to grade each output, and a flow is one path through the app such as complaint triage. Six flows means six evals, never one grand unified eval. The right move is to build the one that was asked about and stop: complaint inputs, a runner calling the triage entry point, and a grader for triage outputs.